**Python example for detaching an EFS bucket?**

*Need the SDK call to take a workspace off our bucket, and a way to check the result.*

Update the workspace with the Enterprise Frontier Safeguards (EFS) beta value `efs-2026-10-01`. This Python SDK code uses the Admin API to detach a customer-owned bucket:

```python
import anthropic

client = anthropic.Anthropic()

workspace = client.beta.organization.workspaces.update(
    "wrkspc_01AbCdEfGhJkLmNpQrStUvWx",
    inference_data_privacy={
        "safeguards_storage": {"type": "internal"},
        "human_review": {"type": "enabled"},
    },
    betas=["efs-2026-10-01"],
)

privacy = workspace.inference_data_privacy
if privacy and privacy.safeguards_storage:
    print(f"safeguards_storage: {privacy.safeguards_storage.type}")
```

The returned workspace holds the setting at `workspace.inference_data_privacy.safeguards_storage.type`. The request turns `human_review` to `enabled` for a reason: Anthropic can reject a detach that would leave Anthropic Human Review off. Only `safeguards_storage` changes here, so include `transcripts_storage` if it points at your bucket as well.